"Same tokenizer, so the budget stands," reads a note in the migration ticket for a property manager's maintenance-request agent. The agent is moving from Claude Haiku 5.5 to Claude Sonnet 5.6, and it sends a system prompt plus several tools with each call.

The first half of the note is right. Claude Sonnet 5.6 uses the same tokenizer, the component that turns text into tokens, as Claude Haiku 5.5, Claude Sonnet 5.5 and Claude Sonnet 5. Usage can still move, because the API can add a different number of tokens for the system prompt and tools. Counting only the tenant's message text would miss that difference.

The reliable check is to compare whole requests. The developer picks a few typical ones, complete with system prompt and tool definitions, sends each to both models, and compares the token usage before updating the budget.